**`maskDuplicates` in `sandbox.credentials.files`**

`maskDuplicates` is a Boolean field of a Claude Code `mask` entry, and it defaults to `false`. When it is `true`, Claude Code also replaces verbatim copies of each masked value elsewhere in the credential file that sandboxed commands read, such as a secret pasted into a comment. Matching is done on raw substrings, so reserve the field for long, high-entropy secrets. Claude Code consults it only when `extract` or `decode` is set on the entry.